**Q: What is excel-output.md in the claude-for-legal repo?**

It is the Excel Output Spec, a reference file at `corporate-legal/skills/tabular-review/references/excel-output.md` in Anthropic's GitHub repository anthropics/claude-for-legal. It belongs to the tabular-review skill of the corporate-legal plugin, also titled the Corporate Counsel Plugin. The file defines the Excel workbook that the skill produces, and it opens by saying: "The Excel file is the deliverable most deal teams will actually open. Get it right." It covers how to build the workbook, which sheets to include, what to avoid, and how to neutralize formula injection before writing cells.